Months earlier, Arjun had added an environment variable to his CI scripts to turn down Claude's thinking. The scripts call Claude Code with the `sonnet` alias, and after an update each run ended in an error.

He had hit a breaking change in Claude Code 2.1.354, released December 21, 2026. Sonnet 5.6 became the default Sonnet on most plans and providers, and Sonnet 5.6 gives an error if `CLAUDE_CODE_EXTRA_BODY` sets thinking to `disabled` or to `between_tools`.

There are two fixes. The first is to drop the thinking setting from `CLAUDE_CODE_EXTRA_BODY` and carry on with Sonnet 5.6. The second is to pin Sonnet 5.5 instead of relying on the alias, because Sonnet 5.5 accepts `between_tools`. Arjun's scripts use `between_tools`, so either route works for him, and he drops the setting to stay on the newer model.